A developer building a recipe-planning chatbot learns ten turns into a chat that the cook has switched to a kitchen with no oven. Her workaround is to glue a bracketed note onto the user's next message, where it counts as text from the end user instead of a rule from the app.

The Claude Messages API offers a mid-conversation system message for this: an entry in the `messages` array with `"role": "system"`. Its `content` takes a plain string or content blocks, the same as a `user` or `assistant` turn. The instruction applies from that position onward. On a supported model such as `claude-opus-5-6`, she appends it after the latest user turn:

```json
[
  { "role": "user", "content": "What should I cook on Friday?" },
  { "role": "system", "content": "From now on, suggest only recipes that need no oven." }
]
```